**Subagents and the advisor in Claude Code**

Subagents inherit the advisor configured for a Claude Code session. The advisor is the second model that Claude consults for guidance, and the tool is deprecated. Each subagent applies the pairing check, which requires an advisor to rank at or above the model calling it, against its own model. An advisor that ranks below the session's main model isn't attached to the main model's requests, yet a subagent whose model satisfies the pairing may still use it.